**Q:** In a multiagent Claude Managed Agents session, agent A (the coordinator) calls B, and B calls C. All three set web domain lists. Does C's list override the others, like CSS?

**A:** Nothing overrides. Every list on the path to a thread applies at the same time. A roster agent such as C is bound by its own lists, the lists of every agent that called it, and the coordinator's current lists. The `allowed_domains` lists intersect, and the `blocked_domains` lists union. If A allows `example.com` and `arxiv.org` while C allows only `arxiv.org`, C reaches just `arxiv.org`. If B blocks `ads.example.com`, C is blocked from it too. A roster agent can narrow its web access and can never widen it.